An organization with two installs of the tunnel stack goes through the Claude Enterprise MCP tunnel upgrade twice, once per install. Each pass ends with a tool call that tests the tunnel. Before that come four steps, in order: verifying the release, rebuilding any self-built images, preparing the new release and applying the change. Files stay untouched until verification succeeds. Together these five steps make up the upgrade to a new release.